**Checking an image's format before sending it to Claude**

An app that lets people attach pictures can check each attachment against a short list before passing it to the Claude Messages API. JPEG, PNG, GIF, and WebP are on that list, and other formats are not among the supported ones. Written as media types, which is how a base64-encoded image declares its format in a request, the four supported entries are `image/png`, `image/webp`, `image/jpeg`, and `image/gif`.